A Claude Code user who sees the following line above the prompt is being told that the turn just finished made five file edits and that they can be replayed:

```text
▶ Replay: 5 edits (press r)  [ Replay ]
```

The number is the edit count, and `[ Replay ]` is a button. This single-line hint shows up at the end of a turn with file edits, and it comes from Replay Theater, a mod (hook-based plugin) in the anthropics/claude-code-playground repository.